"Agentic transformation" is the heading Anthropic gives to one part of its case for Claude Code in code modernization. Under it, Anthropic says Claude Code performs dependency mapping, which charts how parts of a codebase rely on one another, and helps with incremental refactoring strategies, in which code is restructured in steps. Anthropic adds that this happens while keeping humans in the loop.